**My worry with a prompt rewrite is that our Claude agent gets better answers by rambling and calling tools constantly. Can the eval catch that?**

Yes, if you have the runner log side-channel metrics, which are measurements recorded on each case in addition to output quality. The runner is the script that sends each input through your app. Four of the available metrics speak to your worry:

- output length, in words or tokens
- tool-call count
- latency
- cost

With these beside the quality grade, a rewrite that scores higher while producing longer answers or making more tool calls is visible case by case. In an eval built with `/claude-api build-eval`, you choose the metrics that matter for your product, and the chosen ones appear as columns in the report's full viewer.